Rate limit errors on the Claude API can follow a short burst of requests even when the minute's total stays under the stated figure. Limits may be enforced over shorter intervals than the one they are expressed in. For example, 60 requests per minute (RPM) might be applied as 1 request per second, in which case five requests sent in the same second could exceed the limit.